Which conversation contained the message that an Anthropic reviewer viewed? The parent field of an Access Transparency event can't say for now, because resources with parents aren't supported yet. In an `anthropic_access` activity read from the Compliance API Activity Feed, that field currently comes back as `null` or is missing altogether. Once such resources are supported, it is meant to identify the parent of the accessed content, a containing conversation ID being one example. Its name is `resource_details.parent`.